**Q: I have low vision and use a magnifier, and a teammate is colorblind. Should we both switch on Claude Code's screen reader mode?**

No. Screen reader mode replaces the visual interface with linear text for tools such as VoiceOver and NVDA. Claude Code has separate options for the other needs, and you set those instead:

- **Screen magnifier:** set the `CLAUDE_CODE_ACCESSIBILITY` environment variable to `1`, which keeps a terminal cursor visible.
- **Reduced motion:** set `prefersReducedMotion` to `true` in settings, which reduces or removes animations.
- **Colorblind-friendly colors:** set `theme` to `dark-daltonized` or `light-daltonized`.

You would use `CLAUDE_CODE_ACCESSIBILITY`, and your teammate would change `theme`.